A mobile developer asked Claude Code a quick aside about two caching options, read the answer, and closed it. Ten minutes later she wants to ask which of the two is simpler, and she starts retyping the earlier answer so the new question makes sense.

The retyping is unnecessary with `/btw`, the command for side questions that stay out of the conversation history. In the terminal's dismissible overlay for a local session, Claude answering `/btw` sees the main conversation and also her newest 20 `/btw` exchanges. Her new question can refer to the earlier one:

```
/btw which of those two options is simpler?
```

Those exchanges stay visible until she clears them, which the `x` key does in the overlay once an answer has appeared, or until she exits Claude Code.